**What disappears outright when Terraform destroys Managed Agents objects**

Before destroying Claude Managed Agents objects with the Anthropic Terraform provider, know which ones leave no archived copy. Environments, vaults, vault credentials and memory documents are deleted; their types are `anthropic_beta_environment`, `anthropic_beta_vault`, `anthropic_beta_vault_credential` and `anthropic_beta_memory`. A skill goes with its full set of versions (`anthropic_skill`). A memory store is deleted only if it isn't archived (`anthropic_beta_memory_store`). Where a resource has deletion protection and it's still on, as it is by default, `terraform destroy` reports an error instead of deleting.